`client.beta.messages.toolRunner` is the beta tool runner in the Claude API TypeScript SDK, and passing `stream: true` makes it stream. Consuming it takes two nested loops. The outer one iterates over tool runner iterations (messages), and the inner one processes the stream events of the current iteration.

```typescript
// getWeather is a tool created with betaZodTool
const runner = client.beta.messages.toolRunner({
  model: "claude-opus-5-6",
  max_tokens: 64000,
  tools: [getWeather],
  messages: [{ role: "user", content: "What's the weather in Paris and London?" }],
  stream: true,
});

for await (const messageStream of runner) {
  for await (const event of messageStream) {
    // handle each event
  }
}
```